tax-prep, in Anthropic's small-business plugin, lists these trigger phrases: "quarterly taxes," "estimated tax payment," "how much should I set aside," "1099s," "1099-NEC," "W-9s," "year-end tax prep" and "get my books ready for my accountant." It also triggers on any phrasing that suggests a tax deadline is coming, and on a question about net profit or YTD (year-to-date) income that sounds like worry about a tax bill. An owner who says that the period's books are already closed is routed directly to the tax-season-organizer skill instead.